**Q: So a user messaged us mid-approval: she's logged in to Claude with her personal account, not her company one. Is she stuck?**

She can sort it out right there. The Linked billing approval page displays which Claude account is signed in and gives her a way to switch, so she can move to her work account on that page. This matters because the page offers only the signed-in account's Claude organizations, and your app has no way to choose the account for her.

Tell her, too, that the page can ask someone to sign in again even when they're already signed in. That prompt is a normal part of the approval. Linked billing is a beta feature under Claude Platform OAuth, and the flow may change.